# How to upgrade the Anthropic C# SDK from 0.1.0 to 12.0.0

A C# project that calls the Claude API and still uses version 0.1.0 of the Anthropic C# SDK crosses four releases with breaking changes on the way to 12.0.0. A breaking change is one that can require existing code to be edited. Check them in release order.

1. **Find code that modifies SDK models.** Version 0.2.0 (2025-11-05) made models immutable, meaning that an object can't be altered after it is created. The same release added request timeouts, a response validation option, option modification, and the ability to clear thinking in context management.
2. **Check the package name.** Version 10.0.1 (2025-11-18) renamed the C# package to `Anthropic` and enabled NuGet publishing. Its README was updated for NuGet instead of just GitHub.
3. **Work through the four breaking changes in 10.0.1.** The SDK moved from `DateTime` to `DateTimeOffset`, flattened its service namespaces, gave some types new names, and started interpreting null as omitted in some properties. Review date handling, `using` directives, type references and any place that passes null on purpose.
4. **Review how properties are used.** Version 11.0.0 (2025-12-01) switched the client to readonly types for properties. Version 12.0.0 (2025-12-10) listed that same breaking change again.

Versions 11.0.0 and 12.0.0 also both reported one performance improvement, which was asynchronous deserialization in `HttpResponse`.

| Version | Date | Breaking change |
|---|---|---|
| 0.2.0 | 2025-11-05 | Immutable models |
| 10.0.1 | 2025-11-18 | `DateTimeOffset`, flattened namespaces, renamed types, null as omitted |
| 11.0.0 | 2025-12-01 | Readonly property types |
| 12.0.0 | 2025-12-10 | Readonly property types |